**Can a destructive command get past the auto mode classifier?**

*I've kept my Claude Code allow rules tight, nothing like `Bash(*)`. With auto mode on, the classifier is a second safety net for everything those rules approve, isn't it?*

Not by default. The classifier in auto mode blocks tool calls it judges irreversible, destructive, or aimed outside your environment, but Claude Code resolves narrow Bash and PowerShell allow rules before it runs (unless the command carries per-command allowed domains). A narrow rule can therefore pass a destructive argument that the classifier never sees, such as a script path or a flag that the rule's prefix didn't anticipate.

To suspend those rules while auto mode is active, add this setting:

```json
{
  "autoMode": {
    "classifyAllShell": true
  }
}
```

Commands that relied on an allow rule will then wait for a classifier decision.